A potter who sells mugs on Etsy notices a few orders arriving from Berlin and Lyon, but every product page in her shop is written only in English. She wants shoppers in other countries to read about her work in their own language, without text appearing in her shop that she has not seen.

Translate Listings for Etsy, a plugin in the Claude marketplace, addresses this. It translates Etsy listings for buyers abroad and shows the title, description and 13 tags side by side in German, French, Spanish and other languages. It works on one listing or on many, and it translates messages from buyers too. On the question of control, the plugin's listing tells sellers: "You approve what goes to your shop." The potter can install it from its marketplace page with the "Add to Claude" button.